Running one app on the same model across the Claude API, Claude Models on Google Cloud (Anthropic managed), and Claude Platform on AWS narrows the choice when the app uses async tools. This beta feature of Claude Managed Agents keeps the agent responsive while tools run. Claude Mythos 5.2, 5.1, and 5 drop out, because AWS doesn't list them. Any of the 11 models that AWS does list, such as Claude Opus 5.5 or Claude Haiku 5.5, works on the other two, and those models come from the Fable, Opus, Sonnet, and Haiku families.